A cleanup job that Tomasz maintains for a game studio writes "content gone" to its log the instant a delete request succeeds. A colleague reviewing the script asks whether that line is accurate.

It overstates things. The job calls the Claude Compliance API's Delete Code Artifact endpoint, `DELETE /v1/compliance/apps/code/artifacts/{artifact_id}`, and a 200 from that endpoint means two things: the deletion is initiated, and the Artifact is claimed. The removal of the content completes asynchronously, so the status code alone does not show that it has finished.

Tomasz can change the log line to "deletion initiated" and record the `code_artifact_id` value from the response body next to it. The asynchronous finish does not open a window for changing his mind: the delete is permanent, takes in all versions of the Artifact, and cannot be undone.